**Allowlist validation for bash tool commands**

An allowlist is an explicit set of commands that an application permits. With Claude's bash tool on the Claude API, the application should check each requested command against one before running it. It is preferred to a blocklist, which names forbidden commands and misses any that weren't anticipated. This validation is an addition to isolation: the session should still run in a container or virtual machine, which remains the real control.